**`InitSDK` in the Zoom Meeting SDK Linux transcription bot**

`InitSDK` is the call that initializes the Zoom Meeting SDK for Linux, and it is step 1 of the transcription bot pattern in the Zoom plugin's Meeting SDK Linux guide. It takes an `InitParam` in which the pattern sets the web domain to `https://zoom.us`, enables logging by default, and selects heap memory mode for raw audio data. The guide describes this step as stable across versions.

```cpp
InitParam init_params;
init_params.strWebDomain = "https://zoom.us";
init_params.enableLogByDefault = true;
init_params.rawdataOpts.audioRawDataMemoryMode = ZoomSDKRawDataMemoryModeHeap;
InitSDK(init_params);
```